**`client.beta.sessions.delete`: permanent removal of a session**

`client.beta.sessions.delete` in the Python SDK permanently deletes a Claude Managed Agents (beta) session. The session's record, its events, and its associated sandbox all go. Archiving differs in that it keeps the history. Deletion is not possible for a `running` session, so send a `user.interrupt` event on its own and wait for `idle` before making the call.

```python
client.beta.sessions.delete(session.id)
```